`hillclimb`, invoked as `/claude-api hillclimb`, has a goal named "Cut latency" that suits one stage of Claude API tuning: the model is settled, the effort level is settled, and prompt wording is what the developer wants to work on. It tries alternative wordings against the project's eval, the test that shows whether quality held. That dependency sets the order of work. A project that lacks a runnable eval deals with the gap first, and `/claude-api build-eval` is the subcommand that builds one.